# Code review: a script that sorts reported Claude Code messages

A teammate submitted this shell function to label error text that users paste into support tickets:

```bash
classify() {
  case "$1" in
    *"Sign in again"*)      echo auth ;;
    "Invalid API key"*)     echo auth ;;
    "Invalid "*)            echo other ;;
    "Remote Control"*)      echo other ;;
    *)                      echo other ;;
  esac
}
```

**Comment 1: the first pattern merges two categories.** `Authentication required · Sign in again to continue` is a Claude Code authentication error. The Code tab card reading `Sign in again to continue` and the Code tab banner reading `Sign in again to use Claude Code` are wrapper and IDE errors, which come from the launching program and not from Claude Code.

**Comment 2: three `Invalid` messages get the wrong label.** Besides `Invalid API key`, the authentication category includes `Invalid auth token · Fix external auth token`, `Invalid ANTHROPIC_CUSTOM_HEADERS · Fix the environment variable` and `Invalid request header from the environment · Fix the environment variable`.

**Comment 3: two credential errors reach the default branch.** `Could not resolve authentication method` and `Your apiKeyHelper script is failing` are authentication errors.

**Comment 4: a Remote Control message can be about authentication.** The feature works solely when Claude is used via api.anthropic.com, and `Remote Control is only available when using Claude via api.anthropic.com` is classed under authentication.

Revised branches for these cases:

```bash
"Authentication required"*)                  echo auth ;;
"Sign in again to continue"|"Sign in again to use Claude Code") echo wrapper ;;
"Invalid API key"*|"Invalid auth token"*)    echo auth ;;
"Invalid ANTHROPIC_CUSTOM_HEADERS"*)         echo auth ;;
"Invalid request header from the environment"*) echo auth ;;
"Could not resolve authentication method"*)  echo auth ;;
"Your apiKeyHelper script is failing"*)      echo auth ;;
"Remote Control is only available when"*)    echo auth ;;
```